**Is `max_iterations` the setting for cut-off responses?**

*My code-generation agent's turns end mid-file. Raise `max_iterations`? Claude SDK tool runner.*

No, that controls something else. In the tool runner (beta), `max_iterations` bounds the whole loop of API calls and tool executions. It is what keeps an agent from going around indefinitely.

A truncated turn is fixed at the turn level. The runner allows per-turn retries with changed parameters, so bump `max_tokens` and re-run the turn that was cut off. You can use both controls in one agent.

Ruby has a caveat: if you take over a turn by feeding messages yourself with `runner.feed_messages(...)`, `max_iterations` doesn't count those turns, so count them in your own code.